An engineering manager at a logistics company notices that one developer starts long Claude Code tasks before lunch and walks away. The developer has been leaving these runs in bypass permissions, and the manager wants some safety net in place while nobody is at the keyboard.

When a Claude Code run goes unattended at work, it should stay in auto mode rather than bypass permissions. In auto mode, a classifier still reviews most of Claude's actions for danger, and that net is worth keeping when no person is watching.

The manager should also know the limit. The classifier only flags dangerous actions. It does not check whether the code is correct, so the developer still has to verify the result after coming back from lunch.